Spotting a `whsec_...` string among a deployment's secrets suggests that its self-hosted Claude Managed Agents workers are woken by webhooks. That value checks the signature on each incoming webhook. Handler code doesn't have to hand it to the SDK, since `client.beta.webhooks.unwrap()` finds it in the process environment by itself. The variable the SDK looks for is `ANTHROPIC_WEBHOOK_SIGNING_KEY`, and it is needed only for the webhook-driven approach.